**Review could take weeks and my team wants to try a Covered Model now. What's the tradeoff?**

Covered Models are the models that require data retention. While your Enterprise Frontier Safeguards (EFS, in beta) application is pending, you can use them only with data retention, unless your organization already has a data retention exemption.

For an organization on Legacy zero data retention (Legacy ZDR), the option is to turn on 30-day retention for a workspace. The cost is that Anthropic retains prompts and responses there. Approval won't switch the setting back: it stays on until you change it on the Console's Data retention page at https://platform.claude.com/data-controls/retention, so add that change to your post-approval checklist if you want it off.